**Two places to read a repository resource's `id`**

The resource `id`, written `ID` in C# and Go, identifies one mounted GitHub repository on a Claude Managed Agents (beta) session. Updates to that repository resource, such as rotating its authorization token, require this value. It is returned in the response when the session is created, and it is also available from `GET /v1/sessions/{session_id}/resources`.